A recruiter can have Claude search his inbox, but Claude has no way to send interview invitations, although a colleague's account does. What he lacks are the write tools of the Microsoft 365 connector for Claude, the tools that send email, manage calendar events, create and update files, and send Teams messages.

His administrator works through three steps. First, she confirms that a Microsoft Entra administrator has consented to the updated permission set that includes write scopes. Second, she confirms that write tools are enabled in the Microsoft 365 connector configuration, or that the recruiter is covered by a role-based access policy granting them; Enterprise plans can enable write tools for a subset of users through custom roles. Third, she has the recruiter disconnect and reconnect Microsoft 365 in Customize > Connectors.